**Noticing a task moved without having been asked**

A person who opens Claude Desktop after a migration to Claude Enterprise may find that a scheduled task in the Claude tab now runs in the cloud, even though no confirmation ever appeared. That is the expected behavior for tasks that are on, when their owner can run cloud tasks and the HIPAA configuration isn't applied to the organization. Nobody is consulted beforehand and the result is visible only once it's done, because Claude Desktop carries out the cloud move of scheduled tasks in the background.